**We have two Argo CD instances, one on 3.1 and one older. Does moving the Claude Enterprise MCP tunnel to a new release work the same on both?**

The timing is the same, but the way you set the chart differs. On either instance, set the chart in the Application only after the upgrade's checks pass. The upgrade procedure for a new release verifies and prepares it first.

- **Argo CD 3.1 or later:** put the chart's digest in `targetRevision`.
- **Earlier versions:** copy the verified chart into a registry that you control and that has immutable tags, then set its exact version.

After that, start a manual sync and follow the rollout with `kubectl -n mcp-tunnel rollout status deployment/mcp-tunnel`, substituting your install name if it isn't `mcp-tunnel`.